Every season, a volunteer coordinator for a youth football league registers teams on a tournament website. The routine involves opening a menu that only appears under the mouse pointer, pressing a button, and typing team names into a long row of boxes. She wants to know whether an assistant could handle the mouse and the typing as well as the reading.

The listing for Kapture Browser Automation, a Claude marketplace plugin that controls browsers through the Model Context Protocol (MCP) and Chrome DevTools, names three key features that cover this. It can navigate and control browser tabs. It can click, hover and interact with page elements. It can also fill forms and input fields. Among its tools are `navigate` and `new_tab` for moving around, `hover` and `click` for the menu and button, and `fill` and `select` for the form.